**A spare Windows server as a memory host? Not supported**

Repurposing a Windows server to run self-hosted sandboxes with memory stores is not a supported setup in Claude Managed Agents (beta on the Claude API). The worker, which downloads each store and syncs changes back, needs a host with a POSIX filesystem. The reason lies in how memory files get opened: each open by the worker requires `O_NOFOLLOW`. Choose a POSIX host for any worker whose sessions attach memory stores.